`client.messages.stream(...)` offers helpers on top of a stream in the Anthropic Python SDK: accumulation, SDK-specific events and access to the final message. Its alternative, `client.messages.create(..., stream=True)`, provides only an iterable of the stream's events. Because that form doesn't build up a final message object, it uses less memory, and the caller goes without the assembled message.